**Server-managed settings and self-hosted sessions on Bedrock or Agent Platform**

Server-managed settings are policy delivered from claude.ai, and they don't reach a self-hosted Claude Code session whose model requests go to Amazon Bedrock or Google Cloud's Agent Platform. The organization policies that an Owner sets in Claude Code admin settings are missing there as well, so Claude Code doesn't enforce them inside the session. An operator of a self-hosted environment (public beta on Team and Enterprise plans) puts any rule that has to apply into the managed settings file of the runner image, the image for the process that starts sessions.